# Decision Guide: Choices You Make When Using feature-dev

Anthropic's Feature Development Plugin leaves several decisions to the developer. This guide pairs them with the plugin's own advice.

**Should you run the full workflow or a single agent?** The full 7-phase workflow is recommended for new features, and the plugin's best practices say to use it for complex features because the phases ensure thorough planning. It starts with a command:

```bash
/feature-dev Add rate limiting to API endpoints
```

For one task on its own, an agent can be invoked manually in plain language. Use "Launch code-explorer to trace how authentication works" to explore, "Launch code-architect to design the caching layer" to design, or "Launch code-reviewer to check my recent changes" to review.

**Should you read the files that Phase 2 suggests?** The plugin says yes. Phase 2 (Codebase Exploration) identifies key files, and reading them helps you understand the context.

**How much care do the Phase 3 questions need?** Answer these clarifying questions thoughtfully, since Phase 3 prevents future confusion.

**Which Phase 4 design should you take?** Choose the architecture deliberately. In the plugin's words, "Phase 4 gives you options for a reason".

**When does coding begin?** That depends on you. Phase 5 (Implementation) waits for your explicit approval, and implementation only starts after you give it.

**Should you skip review?** The plugin advises against it, because Phase 6 (Quality Review) catches issues before they reach production. After its findings are presented, you choose to fix now, fix later, or proceed as-is.